**Reviewing a PR that adds subagents: should it also touch our beta headers?**

*The diff adds a `multiagent` block to our Claude Managed Agents Python code and nothing else. I expected a new opt-in header alongside it.*

The diff is complete on that point. Multiagent sessions, where a coordinator agent delegates to subagents, have no beta header of their own. They run under `managed-agents-2026-04-01`, which the SDK sets automatically on all `client.beta.agents.*` and `client.beta.sessions.*` calls. A Python call like this needs no header argument:

```python
agent = client.beta.agents.create(
    name="Research assistant",
    model="claude-opus-5-6",
    system="Delegate independent sub-questions to copies of yourself. "
           "When a request needs dozens of sources read, start a workflow run.",
    multiagent={"type": "multiagent_20261001",
                "subagents": {"type": "enabled", "predefined_agents": [{"type": "self"}]},
                "workflows": {"type": "enabled"}},
)
```